**Decision guide: where can a Managed Agents workload set effort?**

Effort is the Claude setting that governs how many tokens go into a response. With Managed Agents you set `effort` on the agent's model object, or in a session's model override. Choose the platform first and the model second.

*Which platforms qualify?* Besides the Claude API, three list effort for Managed Agents: Amazon Bedrock, Claude Platform on AWS and Claude Models on Google Cloud (Anthropic managed). Effort is listed for the Messages API alone on Amazon Bedrock (bedrock-runtime), Claude Models on Google Cloud (Google managed), Microsoft Foundry (hosted on Anthropic) and Microsoft Foundry (hosted on Azure).

*Is a Claude Opus, Sonnet, Haiku or Fable model enough?* Any of the three works. Claude Platform on AWS has the narrowest set, identical for Managed Agents and the Messages API: Claude Fable 5.2, 5.1 and 5; Claude Opus 5.6, 5.5, 5, 4.8, 4.7, 4.6 and 4.5; Claude Sonnet 5.6, 5.5, 5 and 4.6; and Claude Haiku 5.5. It has no Claude Mythos model.

*Do you need Claude Mythos 5.2 or Claude Mythos 5.1?* Managed Agents on Amazon Bedrock covers those fifteen models plus these two.

*Do you need Claude Mythos 5?* Outside the Claude API, look to Claude Models on Google Cloud (Anthropic managed). It covers the same fifteen plus Claude Mythos 5.2, Claude Mythos 5.1 and Claude Mythos 5, and the eighteen apply to both APIs.

*Do you need Claude Mythos Preview?* Its effort support is listed on the Claude API only. No Amazon Bedrock, Claude Platform on AWS, Google Cloud or Microsoft Foundry list includes it.